**Doesn't a key sent in a prompt disappear once the turn is over?**

*I always thought of prompt text as throwaway. For a one-off Claude Managed Agents task, I'd tell the agent "use this API key", let it finish, and move on.*

Prompt text is not throwaway here. An API key written into the system prompt or into a user message persists in the session's event history, so neither place is a safe workaround for passing a secret.

There are two proper routes. The first is a vault credential, which Anthropic stores and injects into outbound requests after they leave the sandbox. The second, for cases a vault doesn't fit, is a custom tool: your own orchestrator holds the key, makes the call and returns only the result to the agent.